**Q: A clinician clicks my app inside the EHR. What happens between that click and the login screen?**

That is the first half of the SMART on FHIR EHR launch flow, as laid out in `smart-auth.md` from the `fhir-developer` skill of Anthropic's Claude for Healthcare plugin. The EHR (electronic health record system) redirects to your app with `iss` and `launch` parameters. Your app fetches `/.well-known/smart-configuration` from the FHIR server to discover the endpoints, then redirects to the authorization endpoint:

```
GET https://auth.hospital.org/authorize?
  response_type=code&
  client_id=my-app&
  redirect_uri=https://app.example.com/callback&
  scope=launch patient/Patient.rs patient/Observation.rs&
  state=xyz789&
  aud=https://fhir.hospital.org&
  launch=abc123
```

Here `aud` is the FHIR server URL, and `launch` repeats the value that the EHR sent. The user then authenticates and authorizes the app.